Tomasz translates contracts and menus as a freelancer, and he reads client messages on his iPhone. When a tricky idiom turns up, he goes back to the home screen and searches for the Claude app by typing its name. He would prefer to find it in the panel he pulls down from the top corner.

That panel is the Control Center, and Claude for iOS can be added to it on iOS 18 and above. Tomasz swipes down from the upper right side of the screen to open the Control Center. He taps and holds, which is how a control gets added, and then taps "Add a Control." In the list that follows, he scrolls to add "Open Claude." From then on, he can access Claude for iOS from the Control Center.